**`rate_limits.spend_limit`**

`rate_limits.spend_limit` fields appear in Claude Code's status line JSON when you are behind a Claude apps gateway. `used_percentage` shows how much of your spend limit you have used and `resets_at` shows when its period resets; both require Claude Code v2.1.251 or later. `used_usd` is your estimated spend in US dollars, `limit_usd` is your limit in US dollars, and `period` is the limit's period. Those three can be absent, and they require v2.1.284 or later on both Claude Code and the gateway.